**Worked example: usage for one past Zoom meeting**

Suppose you want the usage figures for a Meeting SDK meeting that has ended. The "Minutes Calculation for Billing" guide in the partner-built Zoom plugin (anthropics/knowledge-work-plugins) handles this through the Zoom Reports API with a function named `getMeetingUsage(meetingId)`.

First the identifier is prepared. A meeting UUID containing `/` or `//` must be encoded twice before it goes into the URL:

```javascript
const encodedId = meetingId.includes('/') 
  ? encodeURIComponent(encodeURIComponent(meetingId))
  : meetingId;
```

Next, `Promise.all` issues two requests in parallel, each carrying a Bearer access token: `GET https://api.zoom.us/v2/report/meetings/${encodedId}` and `GET https://api.zoom.us/v2/report/meetings/${encodedId}/participants`, the second with `page_size: 300`.

The two responses express time differently. Each participant's `duration` arrives in seconds, while the meeting's `duration` arrives in minutes and is used as host minutes, the billing unit for the Meeting SDK.

```javascript
const participantMinutes = participants.data.participants.map(p => {
  const duration = p.duration; // Already in seconds
  return {
    name: p.name,
    email: p.user_email,
    durationMinutes: Math.round(duration / 60 * 100) / 100
  };
});
```

Take a hypothetical meeting whose `duration` is 30, with three participants whose durations are 1800, 1500 and 900. Dividing by 60 gives 30, 25 and 15 minutes. The function would report `hostMinutes` of 30, `totalParticipantMinutes` of 70 and `participantCount` of 3.

The returned object also carries the topic, the start and end times, and the per-participant list with name, email taken from `user_email`, and minutes. The `totalParticipantMinutes` value is rounded with `Math.round`.